A systems administrator spent weeks assigning roles and tuning settings in Claude for Government Web. On the first day after the move, she expects to find that configuration waiting for her and schedules no time for setup.

She needs to schedule it. Roles and administrative settings aren't copied from Claude for Government Web. What can carry over is each user's own conversations and projects, through the import that users run themselves. Administrators set up the Claude for Government admin portal on their own, and the starting point is the setup wizard. She reaches the portal in a browser, at the agency's Claude for Government address followed by `/gateway`, begins with the wizard, and sets up roles and settings there.